Keeping a first Claude API experiment apart from other Python work calls for its own directory and its own virtual environment, which is an isolated place for packages. The quickstart for Claude Platform sets that up with `mkdir claude-quickstart && cd claude-quickstart` and then `python3 -m venv .venv && source .venv/bin/activate`. With the environment active, one more command brings in the library for calling Claude, the Anthropic SDK for Python:

```bash
pip install anthropic
```